Vision capabilities are the part of Claude that PDF support relies on, and each page of a PDF is processed as an image. One consequence follows directly: PDF processing inherits the limitations and considerations that apply to Claude's other vision tasks. Sending visual material inside a PDF does not exempt it from those constraints, so a developer should review them when planning a feature that reads PDF documents with Claude.